**Does the MCP Registry API spec apply to private registries?**

*My team wants an internal catalog of Model Context Protocol servers. I assumed the registry API spec only describes the public official service, so we'd have to invent our own interface. Right?*

No, the spec is broader than that. The MCP Registry API Specification is an OpenAPI spec, and it defines how any registry exposes MCP server metadata, whether that registry is the official one or a private one. Your internal catalog can follow it instead of using an interface of your own design. The MCP Registry Working Group owns the specification. Keep the spec and the code separate in your planning, though: the official registry's codebase supports only the official instance and is not intended for external deployments.